An engineering manager is introducing Claude Code to six developers who have never used it, and she wants them all working the same way. She types "help me set up Claude Code" and wonders whether packaged bundles are the right starting point.

The claude-automation-recommender skill, from the claude-code-setup plugin in anthropics/claude-plugins-official, tells Claude to recommend installing plugins in four cases. Plugins are installable collections of skills, commands, agents and hooks. The four cases are:

- The user wants to install Claude Code automations from Anthropic's official repository or another shared marketplace.
- The user needs multiple related capabilities.
- A team wants standardized workflows.
- It is a first-time Claude Code setup.

Her situation matches the last two. The skill is read-only, so her team installs any recommended plugin with `/plugin install <plugin-name>`.